A Claude Code user with a particular use case may be unsure whether it calls for a hook, an MCP server, a subagent, CLAUDE.md, or a skill (guidance that Claude Code reads by itself on matching requests). Making that choice among the five is one of the abilities taught in the Claude Academy course "Introduction to agent skills".